**Q: What's running inside the container for the Claude browser automation demo?**

The browser-use-demo in Anthropic's claude-quickstarts repository runs in one Docker container with five layers, listed here from top to bottom:

1. A Streamlit interface, where the user interacts.
2. The Claude API plus the browser tool, through which Claude controls the browser.
3. Playwright with Chromium, which performs the browser automation.
4. An XVFB virtual display.
5. A VNC/NoVNC server, which gives visual access to the browser.

Once the container is up, the Streamlit interface is at http://localhost:8080 and the NoVNC browser view is at http://localhost:6080. Any VNC client can connect to localhost:5900.